To carry context from one day to the next, a board-game rules assistant copies selected messages from yesterday's session and posts them into today's. One copy is refused with a 400. Its developer also wonders where to find the reasoning of the model that the agent consulted.

Both questions concern the advisor in Claude Managed Agents (beta), a model that the primary thread consults mid-turn for guidance. When the advisor is a redacted one, such as `claude-opus-5-6`, the client receives `[{"type": "redacted"}]` in place of the advice. Clients may not send such a block themselves: any event containing a `redacted` block is rejected with a 400. The copying code has to leave those blocks out.

The reasoning can't be fetched at all. Advisor thinking is never surfaced, whether the advisor delivers plaintext or redacted advice.